# Code review: a pre-deploy check for an MCP tunnel upgrade

A pull request for a Claude Enterprise MCP tunnel on Docker Compose adds this shell check. Its description says that the digest was looked up in the registry, and that the team's forward proxy images from the previous release will be reused.

```bash
cosign verify \
  --certificate-identity-regexp '^https://github\.com/anthropics/(mcp-gateway|tunnel)/\.github/workflows/publish\.yml@refs/heads/main$' \
  --certificate-oidc-issuer https://token.actions.githubusercontent.com \
  us-docker.pkg.dev/anthropic-public-registry/images/tunnel-gateway@<gateway-digest>
```

**Comment 1: the flags are right.** Both the identity pattern and the OIDC issuer match the expected values. If the signing identity ever changes, take the new `--certificate-identity-regexp` value from the MCP tunnel releases page. Make sure that the machine has cosign 3 or later.

**Comment 2: provenance is unchecked.** Add `cosign verify-attestation --type slsaprovenance1` with the same two flags.

**Comment 3: two artifacts are missing.** Run both commands on `charts/tunnel@<chart-digest>` and `images/tunnel-client@<client-digest>` too, under the same `us-docker.pkg.dev/anthropic-public-registry/` prefix.

**Comment 4: the digest came from the wrong place.** An older signed release also passes the signature check, so a pass doesn't show that a registry digest is the release you want. Copy the chart version and all three `sha256:` digests from the releases page.

**Comment 5: there is no deploy rule.** Loop over the three references, print `Verified $REF` only after both commands succeed, and exit on failure. Three `Verified` lines, for the chart, the gateway image, and the client image, mean that you deploy by those digests, copying the release to a private registry if you use one. Anything fewer blocks the deployment.

**Comment 6: rebuild the proxy images.** Images built for a forward proxy on a different release have to be built again on the release verified here.